**Troubleshooting: Jira and the repository disagree about a change**

**Symptom.** A team uses Claude Code to produce Markdown artifacts such as `spec.md` and `plan.md`, following Claude Academy's AI-native SDLC playbook. It also tracks work in Jira. The ticket and the Markdown file describe the change differently, and nobody knows which is correct.

**Cause.** No system was named the source of truth for that artifact, and the two records are not linked. Removing Jira is rarely the answer. Systems like Jira, requirements tools, Figma and change boards are hard to displace because auditors and regulators already accept them, so the AI-native process has to fit around what exists.

**First fix: establish linkage.** This is the minimum bar and a good starting place during the transition. Every Markdown artifact notes the record ID, and every legacy record contains the commit SHA of the Markdown file. Be aware that linkage still has two sources of truth.

**Further fix: declare one authority.** Pick one system per artifact and let the others keep a copy or a link. Different artifacts can have different choices. If the legacy system is chosen, whether Jira, ServiceNow or the requirements tool, it holds the authoritative record and the Markdown files become working copies. In that configuration Claude reads the record when the session starts. It then writes the outcome back through a Model Context Protocol (MCP) connector in the same session that produced the spec or the plan.